The Admin role in Claude Console is the only role that can request deletion of a Claude Console organization. Members of the organization who hold any other role cannot make that request. Because deletion impacts all members of the organization, a Console Admin's request affects the other users as well as the Admin who submits it.